Retrieving use cases, a use-case table summary or use-case tables through Claude maps to three tool names: `getUseCases`, `getUseCaseTableSummary` and `getUseCaseTables`. Creating a custom dashboard widget maps to a fourth, `createCustomDashboardWidget`. The Claude marketplace shows all of them in the tool list of the Monte Carlo MCP (Model Context Protocol) server, an integration for data & AI observability.